Anthropic has two Zero Data Retention (ZDR) options that can be told apart by behavior. One opens up Claude's most capable models, applies Anthropic's automated safety monitoring, and places Sealed Safety Data (encrypted prompts, responses, and model reasoning) in the customer's own bucket; that is the beta Enterprise Frontier Safeguards (EFS). The other keeps no Sealed Safety Data, goes unmonitored by the automated system, and restricts which models and capabilities are available; that is Legacy ZDR.